Nikolai maintains a shared HTTP wrapper for his company's internal services. A colleague wants to use it to save notes into a memory store on Amazon Bedrock, and Nikolai has to decide which Anthropic-specific headers the wrapper should be able to send.

The Claude API's beta Create a Memory endpoint on Amazon Bedrock, `POST /anthropic/v1/memory_stores/{memory_store_id}/memories`, creates a memory, a text document at a path inside a memory store. It accepts two optional headers: `anthropic-version`, a string, and `anthropic-beta`, an array of AnthropicBeta values. Anthropic's example curl request sends them like this:

```bash
-H 'anthropic-version: 2026-10-21' \
-H 'anthropic-beta: managed-agents-2026-04-01'
```

Nikolai adds both as configurable settings with these values. He treats the beta setting as a list because the header is typed as an array.